A beekeeping co-op's README states that hive-inspection notes must be categorized with low randomness so results stay steady. After moving to the `anthropic` Python SDK 1.x, the developer starts hand-building HTTP requests, because `messages.create()` now raises `TypeError` for `temperature`.

The SDK has a simpler route. Whatever is passed in `extra_body` is merged into the request JSON as-is, so the setting reaches the Claude API without appearing in the method signature:

```python
# 0.x
client.messages.create(..., model="claude-sonnet-4-6", temperature=0.2)

# 1.x
client.messages.create(..., model="claude-sonnet-4-6", extra_body={"temperature": 0.2})
```

Three conditions must all hold. The code sends API version `2023-06-01`, the pinned model accepts the setting (Claude Sonnet 4.6 does), and the code visibly depends on it, as the README shows here. If any one fails, the argument is deleted. Opus 4.7 and later return a 400 for it, and `2026-10-21` rejects it on every model.